A developer who wants a small, running remote MCP server to build on, in either TypeScript or Python, can take one from the mcp-server-dev plugin in Anthropic's anthropics/claude-plugins-official repository on GitHub. One example uses `@modelcontextprotocol/sdk`, the other uses FastMCP 3.x, and both speak streamable HTTP. The intended workflow is to begin with the minimal server and extend it with tools afterwards. Both examples live in the `build-mcp-server` skill's reference file `remote-http-scaffold.md`.